Developers who tag claude.ai projects with the SDK or the `ant` CLI don't have to write a beta header by hand, as both tools send it for them, and they should be on the latest version of whichever one they use. Requests made any other way to the Claude Enterprise project tag endpoints must supply the header themselves each time. The required beta value is `ce-project-tags-2026-10-09`.